`anthropic.BetaSessionResourceAddParams` is the params struct for attaching a file to a Claude Managed Agents session (beta) that is already open, using the Anthropic Go SDK. It holds a `BetaManagedAgentsFileResourceParams` value whose `FileID` names a previously uploaded file. The struct is passed to `client.Beta.Sessions.Resources.Add` after the context and the session ID.

```go
resource, err := client.Beta.Sessions.Resources.Add(ctx, session.ID, anthropic.BetaSessionResourceAddParams{
    BetaManagedAgentsFileResourceParams: anthropic.BetaManagedAgentsFileResourceParams{
        FileID: file.ID,
    },
})
if err != nil {
    panic(err)
}
```